**I have an agent and an environment created already. What does the Go call that actually starts a Claude Managed Agents session look like?**

Call `client.Beta.Sessions.New` with `anthropic.BetaSessionNewParams`. Its job is to join the two things you made: `Agent` references the existing agent, and `EnvironmentID` names the existing environment. This version also gives the session a `Title` and enables async tools through `AsyncTools`:

```go
session, err := client.Beta.Sessions.New(ctx, anthropic.BetaSessionNewParams{
    Agent:         anthropic.BetaSessionNewParamsAgentUnion{OfString: anthropic.String(agent.ID)},
    EnvironmentID: environment.ID,
    Title:         anthropic.String("Auth module review"),
    AsyncTools: anthropic.BetaManagedAgentsSessionAsyncToolsParamsUnion{
        OfEnabled: &anthropic.BetaManagedAgentsSessionAsyncToolsEnabledParams{},
    },
})
if err != nil {
    panic(err)
}
```

When the session must use a specific agent version, swap `OfString` for the `OfBetaManagedAgentsAgent` variant, which Go SDK 2.16.0 and earlier call `OfBetaManagedAgentsAgents`.